Searching a CloudFormation stack for a way to substitute a second encryption key, a developer at a car-wash membership app finds none. The Amazon S3 bucket's default key was changed after activation, Anthropic refused to connect the bucket to a Claude workspace, and the IAM console shows a role called `anthropic-efs-ingest`. The tempting shortcut is to delete the registration and submit the same bucket once more.

That shortcut is the wrong move. For customer-owned storage with Enterprise Frontier Safeguards (beta), Anthropic's CloudFormation template and Terraform file configure the roles for one key, and neither has a supported way to use another. The procedure for changing keys covers only roles created with your own tooling.

The role name matters too. A setup with fixed role names, such as `anthropic-efs-ingest`, shouldn't have the same bucket registered again. The developer should create a new bucket using the setup file from Anthropic.